**Are Managed Agents dreams covered by zero data retention? And do session transcripts go away by themselves afterward?**

Dreams in Claude Managed Agents are not eligible for zero data retention (ZDR). The one exception is self-hosted Managed Agents under Legacy ZDR. A dream is the research-preview job that reads a memory store and past session transcripts to build a reorganized store.

Transcripts don't disappear on their own. Sessions are stateful resources, and their transcripts persist until you delete them. The session that runs a dream's pipeline is archived, not deleted, when the dream reaches a terminal state, so its transcript stays available too.